Biscuit the beagle is described on the shelter's adoption page as a shy cat who loves windowsills. The shelter's Rust tool had Claude write pet bios in bulk, then paired the first answer with the first animal, the second with the second, and so on.

Pairing by position fails because the Message Batches API on Claude Platform returns results in any order. In the Anthropic Rust SDK, each `BatchCreateRequest` carries a `custom_id`, and the same value comes back as `line.custom_id` on that request's result line. Setting it to the animal's record key fixes the mix-up:

```rust
let request = BatchCreateRequest::builder().custom_id("pet-biscuit").params(params).build();

// After the batch has ended:
let mut results = client.messages().batches().results(&batch.id).await?;
while let Some(line) = results.try_next().await? {
    let id = line.custom_id; // "pet-biscuit" on Biscuit's result
    println!("result for {id}");
}
```

The tool looks up each animal by `id` before saving the bio.